A property management firm runs an all-day maintenance dispatcher on the Claude API. It has three complaints: too many tool descriptions loaded at the start, a high bill for resending them, and a history clogged with the morning's closed work orders. The developer assumes only one fix can be chosen.

On Claude Platform, tool search, programmatic tool calling, prompt caching and context editing can be used together, because each solves a different part of the problem. The dispatcher could combine three:

- Tool search loads fewer tool definitions, keeping them out of context until Claude asks for them.
- Prompt caching amortizes the cost of the definitions that remain.
- Context editing trims stale `tool_result` blocks (old tool outputs) as the conversation grows.

Programmatic tool calling, which runs a chain of tool calls as one script, can join them if such chains appear.